plan-zoom-integration, a skill in the partner-built Zoom plugin within Anthropic's knowledge-work-plugins repository, instructs Claude to divide a Zoom integration's implementation into four phases. In the order given, they are prototype, core integration, reliability, and launch. This is step four of the skill's six-step workflow, and its wording is "Break implementation into phases: prototype, core integration, reliability, and launch."